A management console can list the Claude for Government profile as delivered although Claude Desktop read nothing it recognizes, so administrators verify inside the app. An editable configuration window on a device that received the profile signals that failure, whereas a managed device has a read-only window and a banner saying the organization manages the configuration. A launch screen with nothing but claude.ai sign-in likewise shows missing configuration. The healthy screen presents **Sign in with your organization**, and omits claude.ai when the profile has `disableDeploymentModeChooser` set to true.